**Q: Which `values.yaml` edits cut off direct access to Anthropic for a running Helm install of a Claude Enterprise MCP tunnel? The forward proxy is currently listed under `mcpServers` in the egress policy.**

A: Two edits do it. First, give `networkPolicy.egress.anthropic` the forward proxy's IP ranges and port, so that the Anthropic rule points at the proxy. Second, delete the forward proxy from `networkPolicy.egress.mcpServers`. Remove that one temporary entry and leave everything else in the list as it is. Then apply the change to the running stack.

Together, these edits close the pods' direct route to Anthropic. Wait until the tunnel client's `doctor` check shows that every pod uses the forward proxy, because a pod that still connects directly loses its connection when the route closes.